**Q:** To let Claude read Google Cloud Storage through Claude Tag, do I have to mint Google access tokens myself and keep uploading fresh ones?

**A:** You don't. Add a `gcp_service_account_key` credential to the Bundle, and Claude Tag obtains an access token from Google and attaches it to Claude's request. Your part is naming where that credential applies: `allowed_hosts` lists the hosts of the Google APIs that Claude calls, which for Cloud Storage is `storage.googleapis.com`. If Claude calls several Google APIs with this credential, list the host of each. Google's token host can stay off the list. This works through the Claude Tag API, which is in beta and available to Claude Enterprise organizations only.